Imagine having a specialist employee and sorting your tasks into those you would hand to that person and those you would handle personally. Anthropic's Agent SDK workshop (anthropics/agent-sdk-workshop) suggests this test when you design sub-agents, the specialists that a main agent delegates to. The division between the delegated tasks and the kept tasks is what the workshop calls the sub-agent boundary.